**I'm new to Zoom's OAuth setup and I'm staring at a long list of permissions. I just want Claude to list my whiteboards and open one through Zoom Whiteboard MCP. Which ones do I need?**

Those permissions are called scopes. The Whiteboard MCP reference in the Zoom plugin (a partner-built Claude plugin in anthropics/knowledge-work-plugins) says the required user OAuth scope set includes these two:

```text
whiteboard:read:list_whiteboards
whiteboard:read:whiteboard
```

They belong to the user OAuth path that was verified as working for the tools `list_whiteboards` and `get_a_whiteboard`. Note the wording: the plugin's reference says the required set "includes" these scopes, so it names them as necessary without declaring the list complete.